The founder of an early biotech company has a drug idea and wants to know what comparable studies exist before deciding whether to write a whole trial plan. Research Only mode in the clinical-trial-protocol-skill, part of Anthropic's anthropics/life-sciences repository, covers this case. He selects "Research Only" from the main menu and provides information about the intervention, meaning the device or drug to be studied. The skill then researches similar clinical trials and finds FDA guidance and regulatory pathways. Its deliverable is a research summary, formatted as a .md artifact. At that point he has two choices: continue to full protocol generation or exit. Because the mode ends at the summary, he can read the findings first and commit to the longer workflow afterward.